**PHP here. I called `compact_before_next_turn()` on my Anthropic tool runner, copying a Python example. Wrong name?**

Yes, PHP spells it `compactBeforeNextTurn()`. This is the on-demand compaction helper of the beta tool runner: call it, and the runner compacts the conversation before its next turn. The spelling follows each language:

- Python: `compact_before_next_turn()`
- Ruby: `compact_before_next_turn`
- TypeScript, Java, PHP: `compactBeforeNextTurn()`
- C#, Go: `CompactBeforeNextTurn()`

Two conditions apply after you fix the name. On-demand compaction needs a beta header. It is also unavailable while the runner's `context_management` contains a `compact_20260112` entry, which is the setting for compaction at a token threshold, so a runner uses only one of the two kinds.